Server tools, MCP connector tools and the wait tool share a restriction on the Claude Messages API: calls to them can't be async. An async call is one whose first result has `status: "running"`, with the outcome sent in a later `tool_result`. Programmatic tool calling falls under the same restriction, so a call that Claude's code made can't be async either. Async calls are limited to custom tools that the request defines.